**Q: I build an MCP client, not a server. Does the rule tying server requests to client requests give me migration work?**

No changes are required. SEP-2260, the Model Context Protocol proposal created 2026-02-16, reasons that clients should already handle sampling (LLM assistance) and elicitation (extra user input) requests in the context of their own outbound requests. If your client currently supports out-of-band requests, meaning ones unconnected to anything it sent, you may be able to simplify the implementation. One recommendation does apply to you: a client that receives a server-to-client request with no associated outbound request SHOULD respond with a `-32602` (Invalid Params) error. The SEP documents the accepted design, while the current specification carries any later revisions.